**Q: What stops Claude Code from attaching the same nested AGENTS.md on every file read?**

The built-in agents-md mod checks three conditions in its hook on the `Read` tool before it attaches a subdirectory's `AGENTS.md`. The file must not yet have been given to that agent loop. It must not already be among the context's instruction files, compared by path or, for a project file, by text. And it must not be claimed by a `CLAUDE.md` in the same directory, or imported by one.

The result is that each file is attached once per loop and conversation. When the context is recomputed after a compaction or `/clear`, the count starts over, so a later `Read` under that directory can attach the file again.